**Where is batch processing in the Anthropic Java SDK?**

*We've been calling `client.messages().create(params)` for a while and now want to try message batches. I went looking for a top-level batches method on the client and came up empty. Does the Java SDK support this at all?*

It does. The Anthropic Java SDK supports Batch processing, also called message batches, and it sits one level below where you looked: under `messages()`, in the `client.messages().batches()` namespace.

Here `client` is the same `AnthropicClient` that you already use for individual messages, for example one created with `AnthropicOkHttpClient.fromEnv()`. Start from `client.messages().batches()` for batch work, including listing your batches and paginating through them.